After an accountant's agent clicks "Generate report" in a web bookkeeping tool, a spinner runs for about ten seconds. The agent's developer added a fixed sleep after every action, which slows the whole session.

The browser use tool for Claude (`browser_toolset_20260801` on the Messages API) lets Claude request the pause itself. Its `wait` member takes `duration` and pauses for that many seconds:

```json
{ "duration": 10 }
```

A related member, `hold_key`, takes `text` and `duration` and keeps a key or chord pressed for that many seconds, which helps when a control reacts to a sustained press. For both members `duration` runs from 0 to 30, so one call covers at most half a minute. Your application's executor performs the pause or the hold, and it should check `duration` too, because the range is stated to Claude and not enforced by the API.